**Got `stop_reason: "tool_use"` instead of an answer. Error?**

It isn't an error. In a Claude API response, `stop_reason: "tool_use"` is the signal that Claude wants your code to run a tool. The response includes a `tool_use` content block naming the tool and the input. Run the function, then send the output back as a tool result: a user message holding a `tool_result` block tied to the call's id. In TypeScript:

```typescript
messages.push({ role: "assistant", content: response.content });

const toolResults = response.content
  .filter((block) => block.type === "tool_use")
  .map((block) => ({
    type: "tool_result",
    tool_use_id: block.id,
    content: runTool(block.name, block.input),
  }));

messages.push({ role: "user", content: toolResults });
```

Here `runTool` is your own function that executes the named tool. Call the API again with the updated `messages`, and repeat until the stop reason is something other than `"tool_use"`.